**In Claude Code's Accept Edits mode, does putting an environment variable or something like `timeout` in front of a filesystem command mean I get prompted again?**

Not when the prefix is a safe one. Claude Code 2.1.97 (April 8, 2026) improved Accept Edits mode so that it auto-approves filesystem commands that begin with safe environment variables or process wrappers. The release gave two examples:

```bash
LANG=C rm foo
timeout 5 mkdir out
```

In the first, `LANG=C` is an environment variable prefix on `rm`. In the second, `timeout 5` wraps `mkdir`. The improvement was described for safe prefixes on filesystem commands, and the notes for 2.1.98 (April 9, 2026) repeated it.